Reusable expertise can be attached to an agent built with Claude Managed Agents, which is in beta under the header `managed-agents-2026-04-01`. The purpose is to equip the agent for workflows that belong to a particular domain, and the expertise is filesystem-based. A developer looking for this capability should reach for the feature named Skills.